Two calls or one? Either works when a Claude Managed Agents (beta) session needs a rubric-graded goal, called an outcome. With two calls, you create a normal session and then use the Python SDK's `client.beta.sessions.events.send(session_id=session.id, events=[...])`. With one call, you place a single event in the session's `initial_events` array while creating it, and the rules stay unchanged. What does not work is searching for a dedicated outcome parameter, because `sessions.create()` has none. Both paths carry the same thing: a `user.define_outcome` event.